The Roles settings page in claude.ai (https://claude.ai/admin-settings/roles), under **Organization settings**, is where custom roles are set up and assigned to groups. A custom role's **Admin permissions** tab supplies the names that matter for the Security posture page. **Owner access** is a row on that tab. **Security posture** is another row, when custom roles have it, and its settings **Can view** and **Can manage** give the role access to the Security posture page.